Reviewing logs from an agent that renews fishing licenses online, an engineer spots a page navigation whose address begins with `javascript:`. The approval function let it pass, and code ran on the page, although scripting was never enabled.

In the browser toolset, in beta in the Claude Python and TypeScript SDKs (here with `claude-opus-5`), such a URL in a `navigate` call executes script in the current page even with the `javascript_exec` member off. The `confirm` callable receives it under the name `navigate`, so a check like this one approves it:

```python
if context.member not in {"javascript_exec", "file_upload"}:
    return True
```

Your driver, the class that operates the browser, must refuse `javascript:` URLs. One place for the rule is the URL policy, passed as `url_policy` (`urlPolicy` in TypeScript), which checks the address in each `navigate` call. A policy written to reject these URLs stops them before `confirm` runs.